**Audit came back clean on the eval for our Claude API summarizer. Anything still worth putting on the maintenance calendar?**

Yes, two practices, and both apply whether the audit found ten problems or none. The first is to keep the eval as a living suite: new production failure modes become cases, saturated items are hardened, and the judge that scores outputs is re-calibrated when it drifts. The second is a periodic review by a strong model. Have it read the cases, the rubric and a few graded transcripts, then ask where a reasonable person would disagree with the label. Neither practice is a remedy for a failed audit, so your clean result is no reason to skip them.